**Q: I assumed `x-api-key` is mandatory on every Claude API call. Is that true for listing a compliance role's permissions too?**

No, it is optional there. The List Compliance Role Permissions endpoint (`GET /v1/compliance/organizations/{org_uuid}/roles/{role_id}/permissions`) defines two request headers. The first, `anthropic-version`, is a string and is not marked optional. The second, `x-api-key`, is an optional string.

This example request omits `x-api-key` and sends the compliance API key in an `Authorization` header as a Bearer token:

```bash
curl https://api.anthropic.com/v1/compliance/organizations/$ORG_UUID/roles/$ROLE_ID/permissions \
    -H 'anthropic-version: 2026-10-21' \
    -H "Authorization: Bearer $ANTHROPIC_COMPLIANCE_API_KEY"
```